At a news-digest startup, an engineer investigating a slow morning run has two sets of records: her own for the digest job, and those for the work done at the Claude API. She matches them up by comparing timestamps.

OpenTelemetry can join them in one trace. A span is the record of one operation, and spans can contain others. When the Anthropic SDK is called from inside one of the application's own spans, three levels nest: the application's span contains the SDK span, which contains the API span. In TypeScript:

```typescript
import { trace } from "@opentelemetry/api";

const tracer = trace.getTracer("my-service");

await tracer.startActiveSpan("build_digest", async (span) => {
  try {
    await client.messages.create({
      model: "claude-opus-5-6",
      max_tokens: 1024,
      messages: [{ role: "user", content: "Draft the digest intro" }],
    });
  } finally {
    span.end();
  }
});
```

Here `client` is an `Anthropic` instance. The setup also registers a tracer provider, a context manager for nesting, and a propagator for the `traceparent` header. Claude API tracing is set up separately from SDK tracing.